**Q: Can a Claude Code hook overturn an auto mode denial? I assumed returning `retry` approves the call.**

It doesn't approve anything. A `PermissionDenied` hook, which runs after the auto mode classifier denies a tool call, can only tell the model that it may try again. Return this JSON:

```json
{
  "hookSpecificOutput": {
    "hookEventName": "PermissionDenied",
    "retry": true
  }
}
```

Claude Code then adds a message to the conversation saying the tool call may be retried, but it leaves the denial itself in place. With no JSON from your hook, or with `retry: false`, the denial stands and the model receives the original rejection message. Note that `retry: true` is ignored when the classifier produced no verdict on the action.